**How far a client can trust the joined tool input**

In standard tool streaming, the Claude API buffers and validates each parameter value before sending it. A client can also ask for fragments to be sent as Claude generates them, with no validation on the server. In that mode the joining code stays exactly as it was, because one contract for accumulating `input_json_delta` fragments covers both modes. The assumption that the joined string will parse as JSON no longer holds, however, and the code must be ready for invalid text. This mode is fine-grained tool streaming, switched on per tool with `eager_input_streaming`.